Getting from a visit note, an encounter summary or a discharge note to the diagnosis codes a coder would put on that encounter's claim involves three things: choosing which conditions to include (claim selection), matching each code to the detail the clinician documented (documented specificity), and checking each code instead of recalling it from memory (verified lookup). In the Claude for Healthcare plugin, these three steps are carried out by the ICD-10-CM Coding Skill.